**I'm rewriting a Python Agent SDK script as a C# service on Claude Managed Agents. What do I call to start a conversation?**

Create a session with `client.Beta.Sessions.Create(...)`, then send and receive events on it. In Claude Managed Agents (beta), a session fills the role that `async with ClaudeSDKClient(...)` or `query(...)` played in the Claude Agent SDK. The same operation is available elsewhere under these names:

- Python: `client.beta.sessions.create(...)`
- Go: `client.Beta.Sessions.New(...)`
- Java and Rust: `client.beta().sessions().create(...)`
- PHP: `$client->beta->sessions->create(...)`
- CLI: `ant beta:sessions create`
- curl: `POST /v1/sessions`

Creating the session is only the first step. Your prompt goes in afterward as a `user.message` event, and the agent's replies come back as `agent.message` events.